Tomás, a security analyst at an online retailer, wants to stop Claude Code from reading a secrets folder. He is about to copy the platform team's block list into his own file, fearing his list would wipe theirs.

The copy is unnecessary. When two Claude Code managed settings files (`managed-settings.json` or files in `managed-settings.d/`) set the same list, such as `permissions.deny` or `sandbox.network.allowedDomains`, the two lists combine and duplicates are removed. Nested blocks, such as `env` or `sandbox`, merge key by key, and every key inside follows the same merge rules.

The platform file, `managed-settings.json`:

```json
{ "permissions": { "deny": ["Read(./.env)"] } }
```

His file, `managed-settings.d/20-security.json`:

```json
{ "permissions": { "deny": ["Read(./secrets/**)"] } }
```

The merged policy holds both deny rules. `Read` rules alone don't stop programs such as scripts and MCP servers from opening those files.